Turning a customer list into Google Customer Match or Meta Custom Audiences starts, in the Deepline plugin, with matching that list against first-party records. Replacing an existing audience is also supported, and Deepline's Claude marketplace listing names that option for Meta. The skill responsible for both tasks is deepline-ads-audiences.